`contact_center_contact:read:admin`, described as "View address book information", is a Zoom Contact Center classic OAuth scope that gets and lists address books, address book units, contacts and custom fields. `contact_center_contact:write:admin`, described as "Update address book information", creates, updates and deletes address books, units, contacts and custom fields. The oauth skill of the Zoom plugin in anthropics/knowledge-work-plugins lists the two scopes with their APIs.